**Decision Guide: Use a Partner Skill or Build One for Claude?**

A skill is a repeatable workflow that Claude has been taught. After Anthropic's update of December 18, 2025, a team that wants a new skill can answer the questions below in order.

**Does a partner already offer a skill for the tool?** Start at claude.com/connectors, home of the Claude skills directory. It holds a growing set of partner-built skills, with Notion, Canva, Figma and Atlassian among the contributors.

**If a partner skill fits, does the whole organization need it?** An admin can provision partner skills from the directory organization-wide. Anthropic says this gives teams immediate access to workflows for the tools they already use and requires no custom development.

**If nothing fits, how involved is the workflow?** A user can either describe the desired behavior and have Claude help build the skill, or write its instructions directly. For a complex workflow, uploading skill folders or using the skill-creator is the suggested route.

**Is there an existing skill that is close but not quite right?** Claude can help edit existing skills, which may be the shorter path than starting over.

**Is it clear what the skill will do?** Before enabling any skill, open its preview. Previews show the complete contents so that the user knows exactly how the skill behaves before turning it on.